Bartholomew writes comedy sketches. He groups some of his Claude work under a cheeky title, and a message tells him it can't be shown on his page. He assumed only his handle had to pass any rules.

Anthropic checks more than the username on a Claude profile. Names, bios, links, photos, and collection names are all checked against its rules. A collection is a group of artifacts, the things a person has made in Claude and added to the profile, so his title falls under the check.

When a message says something can't be shown on the profile, the first move is to try something different, which for Bartholomew means a new collection name. If he thinks the message is a mistake, he can contact support. Claude profiles are in beta on Ultra plans, and adding or changing collections requires a paid plan.